**`type`, `mcp_server_url` and `scope`**

`type`, `mcp_server_url` and `scope` are the fields in the `auth` object of a vault credential for workload authorization grants (beta) in self-hosted Claude Managed Agents, which get agents OAuth tokens for protected MCP servers.

```json
{
  "type": "wag",
  "mcp_server_url": "https://mcp.example.com/tickets",
  "scope": "tickets:read"
}
```

`type` is `wag`, and `mcp_server_url` names the MCP server. `scope` takes a list whose items are separated by spaces. When `scope` is absent, the access comes from the authorization server's rules. Keycloak is the exception: there, `scope` should always be set.